How does a program locate relevant content when someone asks a question? One approach converts the text into numbers known as embeddings, keeps those numbers in efficient storage, and compares them by mathematical similarity at question time. Claude Academy's course "Building with the Claude API" identifies this combination of conversion, storage and similarity search as the foundation of RAG, short for retrieval-augmented generation.